Some nights, the summary email from a gym's attendance reporter goes out with no analysis in it. The Python job takes `response.content[0]` from Claude's reply and treats it as the report.

The first content block of a Messages API response isn't always the answer. When Claude uses thinking, its working-out before answering, a `thinking` block comes ahead of the `text` block. With adaptive thinking Claude may think little or not at all on simple requests, so position is an unreliable guide. The fix is to check each block's type, shown here with Claude Opus 5.6:

```python
import anthropic

client = anthropic.Anthropic()

response = client.messages.create(
    model="claude-opus-5-6",
    max_tokens=16000,
    thinking={"type": "adaptive"},
    messages=[{"role": "user", "content": "Explain this week's attendance trend: ..."}],
)

for block in response.content:
    if block.type == "text":
        print(block.text)
```

Only `text` blocks belong in the email body.